Restaurant owners send change requests like "update our opening hours" to a website builder, which forwards them to an agent that searches, edits and rebuilds the site's files. Which of those actions need a gate?

Claude Managed Agents (beta) sets a permission policy per tool. `read`, `glob` and `grep` only read sandbox files and change nothing, so `always_allow` fits them. `bash`, `write` and `edit` normally get `auto`, where the server evaluates each call. Choose `always_ask` for any of those three if you cannot undo its changes outside the sandbox, and for `bash` if you relay end-user text, as this product does.

These Python entries go in the agent toolset's `configs`:

```python
configs = [
    {"name": "grep", "enabled": True, "permission_policy": {"type": "always_allow"}},
    {"name": "edit", "enabled": True, "permission_policy": {"type": "auto"}},
    {"name": "bash", "enabled": True, "permission_policy": {"type": "always_ask"}},
]
```

Left unset, the toolset default is `always_allow`, which runs every call without approval.